An office administrator has found an add-on for Claude Cowork that looks useful. She hesitates, worried that setup will eat her afternoon and that she'll be stuck with it if it doesn't suit her.

Installing a Claude Cowork plugin takes a single click. A plugin is a package of skills, subagents, or connectors built around a specific job, and the step required of her is to approve it. After approval, she can use its skills, which are step-by-step playbooks, in either of two ways: individually, or chained together in a workflow.

The choice is also reversible. She can disable or remove the plugin at any time from settings, so if it turns out not to match her work, she can switch it off or take it out entirely.